A tool can end up running for a call that has already closed. In Claude Managed Agents (beta), this happens when someone is still considering an approval and the call closes meanwhile, as it can following an interrupt or the server's archiving of the calling thread. The approval arrives and the client executes the tool regardless. During the same wait, the remaining calls get no answer. Both effects come from a client loop that processes `agent.custom_tool_use` events one at a time.